A marketing agency calls Claude in three ways: staff experiment with their own keys, a production site uses a shared team key, and a nightly job runs under a machine identity. When Anthropic flags a message, the developer wants to route the ticket to the right owner automatically.

On Claude Platform, the `actor` field does the sorting. It appears in each message read from the Safety Cases API (beta, part of the Compliance API), and its type depends on the sender.

A personal key or a user's sign-in gives a `user_actor`, with the account's `user_id` and `email_address`. A workspace key gives an `api_actor`, with the key's `api_key_id`. A service account gives a `service_account_actor`, with its `service_account_id`.

The router can branch on `actor.type` and look up the matching ID. It also needs a path for `null`, which means that no sender was recorded.